A job-board company wants lower Claude API spend without worse output, across two features: weekly tagging of postings and a live chat for applicants. Three levers with no quality cost suit them differently because of latency. The Batch API saves 50% but returns results within 24 hours, so it fits the tagging and not the chat. A prompt audit, reviewing prompts against the model now running, saved 14% on both model upgrades Anthropic tested, improved quality on one, and ran faster because it took fewer tool rounds. Asking for shorter answers reduced output tokens by 39% and cost by about 13%, with quicker responses. The developer batches the weekly job, then audits the chat prompt and adds an instruction for briefer replies, both of which help waiting applicants.